Shoppers chat with a plant nursery's assistant anonymously, and once they sign in, the code inserts an order-lookup function into the request's `tools`. After the move from Claude Fable 5.1 to Claude Fable 5.2, the first message following sign-in comes back as a 400 error:

```
The block is bound to a different conversation
```

This is the Claude API's prefix check, a breaking change that applies to Claude Fable 5.2 and Claude Mythos 5.2. The check asks whether anything ahead of a thinking block differs from when the model produced that block. It looks at three things: the `system` prompt, the `tools`, and all earlier messages. Adding a tool midway altered one of them.

Declaring the order-lookup tool from the first request keeps `tools` unchanged for the whole conversation and removes that edit.